Can a developer sign off on a Skill that they wrote themselves? For organizations deploying Agent Skills with Claude, the answer should be no: authoring and reviewing belong to different people. The author is expected to follow Skill authoring best practices, and approval needs both a security review based on the review checklist and an evaluation suite. The rule that keeps the two roles apart is called separation of duties.